`/source`, a slash command in the private-equity plugin of Anthropic's anthropics/financial-services repository, tells Claude to load the `deal-sourcing` skill and run a sourcing pipeline in three steps. Claude first discovers target companies, then checks the CRM for existing relationships, and finally drafts personalized outreach emails to founders. The command file states the instruction this way:

```
Load the `deal-sourcing` skill and run the sourcing pipeline: discover target companies, check CRM for existing relationships, and draft personalized founder outreach emails.
```